**Claude Code seems to remember my preferences, and I found a MEMORY.md. Does all of it get loaded every time?**

What you found is auto memory: learnings that Claude saves automatically as you work, such as your preferences. The whole file doesn't necessarily load. At session start, Claude Code loads the first 200 lines or the first 25KB of MEMORY.md, whichever limit is reached first.

A file with many short lines would hit the 200-line limit, while one with very long lines could reach 25KB before line 200. One condition applies: this loading happens only while auto memory is on.